**Provisioned throughput is checked per model**

Provisioned throughput on Claude Models on Google Cloud (Google managed) is looked up model by model. Each model has a page, reached from Anthropic's Claude on Google Cloud models in Google Cloud's documentation, that shows which endpoint types offer it. Pay-as-you-go traffic needs no such check, because the global, multi-region and regional endpoint types all take it.